A session transcript in Claude Managed Agents (beta) goes away only when you delete it. Sessions, in which an agent runs inside its own sandbox, are stateful resources, and their transcripts persist up to that deletion. Managed Agents is not eligible for zero data retention (ZDR), with the exception of self-hosted Managed Agents under Legacy ZDR.